# The Marketing plugin in Claude Cowork and the ad performance recap

Claude Academy describes a marketing workflow called "Recap your ad performance". It runs in Claude Cowork and takes about 10 minutes. The marketer ends up with a summary of how the campaign performed, a recommendation on what to improve, a recap deck, a digest posted to Slack, and a shared artifact that can be refreshed from the underlying data.

A natural starting point for this work is the Marketing plugin, which ships with ready-made skills called by slash commands such as `/performance-report`. The plugin covers creating content, planning campaigns, and analyzing performance across marketing channels. It also helps maintain a consistent brand voice, track competitors, and report on what's working.

Two of its skills sit at opposite ends of a campaign:

- `/campaign-plan` generates a full campaign brief. The brief contains objectives, audience, messaging, channel strategy, a content calendar, and success metrics.
- `/performance-report` builds a marketing performance report with key metrics, trend analysis, wins and misses, and prioritized recommendations.

For a recap, `/performance-report` is the relevant one. Like the plugin's other performance-reporting skills, it is already structured to compare spend, reach, and conversion across platforms and to write the readout, so the marketer does not begin from a blank outline.

The plugin is helpful but not required. Where an admin manages plugins and Marketing is not available yet, the marketer skips that step and asks Claude Cowork for the recap in a plain prompt, which works without the plugin.